**How can I tell whether Claude Code can write to its install folders?**

*I'm new to Linux. My Claude Code install failed and it might be permissions. Is there a quick test?*

Paste this loop into Bash or Zsh. It works on macOS too.

```bash
for dir in ~/.claude/downloads ~/.local/bin ~/.local/share/claude ~/.local/state/claude ~/.cache/claude; do
  mkdir -p "$dir" && test -w "$dir" && echo "writable: $dir" || echo "not writable: $dir"
done
```

It goes through the five default directories the Claude Code install uses. For each one, `mkdir -p` creates the folder if it's missing and `test -w` checks whether you can write to it. You get one line per folder, starting with either `writable:` or `not writable:`. If any line says `not writable:`, take ownership of all of these directories and then run the Claude Code install command again.